Lena inherited a Python file in which the definitions of Claude tools are stored in variables called `s1`, `tool_b` and `newschema`. Each time she edits a function, she has to open all three to find the one that goes with it.

A naming convention solves this. Tool schemas, the JSON definitions that tell Claude what arguments a function expects, are best stored under a consistent pattern such as `function_name_schema`. The variable takes the function's name and adds `_schema` to the end. The `get_current_datetime` function, for instance, pairs with `get_current_datetime_schema`:

```python
get_current_datetime_schema = {
    "name": "get_current_datetime",
    # description and input_schema go here
}
```

The purpose of the pattern is to keep the code organized. Lena renames her three variables after their functions, and she uses the same pattern whenever she copies a schema that Claude generated into the file.